`end_turn` and `stop_sequence` are the two values of the Claude API's `stop_reason` field (the field that tells why generation ended) for which no follow-up action is listed. With `end_turn`, Claude brought its response to a natural finish. With `stop_sequence`, generation reached a custom stop sequence and halted there. They differ from values such as `tool_use` or `max_tokens`, which come with a next step for the application to take.